**Q: Our techs sometimes close repair tickets weeks late or fix them after the fact. How does the Claude for Manufacturing maintenance export cope with that?**

Each file in the plugin's maintenance export spec covers a rolling 90 days of `opened_at`, the timestamp at which a work order was opened. Because of that window, a work order that is reopened or closed late gets picked up on the next export. Late or corrected records are re-exported in full inside the window. When the same ticket appears in more than one file, the newest file wins on `work_order_id`, the ID assigned by the CMMS (the plant's maintenance system).